**TypeError on our user dashboard. Fastest way to have Claude fix it from GitLab?**

Comment on the issue or merge request (MR) where the bug comes up. Claude Code GitLab CI/CD (beta) accepts the request in either place:

```text
@claude fix the TypeError in the user dashboard component
```

Claude locates the bug, implements a fix, and then either updates the branch or opens a new MR. For the comment to start a job, the project needs mention-driven triggers: a "Comments (notes)" webhook and a listener that calls GitLab's pipeline trigger API when a comment contains `@claude`. The job runs in your GitLab runners, with your branch protection and approvals.